**Model Context Protocol (MCP) servers and reference servers**

A Model Context Protocol (MCP) server enables a Large Language Model (LLM) to securely access tools and data sources. Among the available MCP servers, a set of official reference servers has a teaching role: they demonstrate the core features of MCP and show how the MCP SDKs are used. A developer who wants to see the protocol at work in real server code can study these reference implementations.